**Path patterns (optional)** is a field under **Advanced** in a Claude Tag (Claude in Slack) domain block, the bundle entry that stops sandbox requests sent through Agent Proxy to a host. A new block covers all HTTP methods and all paths. Entering regular expressions such as `^/api/npm/` in this field limits the block to some paths. Blocking the whole host is more dependable than matching paths, so leave the field empty when you can.